**Q: Can the entries in `input_examples` be rough sketches, with required fields left out to keep them short?**

No. In a Claude API tool definition, `input_examples` takes an array of example input objects, and each one must be valid against that tool's `input_schema`. An example missing a required property doesn't meet that rule. For a `get_weather` tool that requires `location` and has an optional `unit` of `celsius` or `fahrenheit`, both of these qualify:

```json
"input_examples": [
  { "location": "San Francisco, CA", "unit": "celsius" },
  { "location": "San Francisco, CA" }
]
```

Consider adding the field for complex tools, meaning those with nested objects, optional parameters or format-sensitive inputs.